Forty people have signed up for a darts evening at a village pub, and the landlord has to work out who throws against whom. He suspects that tools for drawing up matches are meant for formal leagues with a few teams, and that a casual night of this size falls outside them.

The Tournament Bracket Maker plugin for Claude includes a component named `tournament-bracket-maker`, and its description covers his case. It is described as being for use when someone organizes a tournament, cup, playoff or game night. That person may want the bracket, the knockout or elimination draw, or the plan of who plays whom. The stated range is 2 to 64 teams or players, in any sport. Forty darts players sit inside that range, while an entry list of 70 would exceed the upper figure of 64.